Only letters, digits, underscores and hyphens should appear in a PKCE code_verifier or code_challenge, going by the format test in the PKCE guide of the partner-built Zoom plugin in Anthropic's knowledge-work-plugins repository on GitHub. PKCE, short for Proof Key for Code Exchange, is an OAuth 2.0 extension for public clients. To confirm the character set, the guide's JavaScript runs each of the two strings through one pattern, `/^[A-Za-z0-9_-]+$/`.

```javascript
console.log('Verifier chars:', /^[A-Za-z0-9_-]+$/.test(code_verifier)); // true
console.log('Challenge chars:', /^[A-Za-z0-9_-]+$/.test(code_challenge)); // true
```